Between uploading a document and reading an answer with references, the work passes from the developer to the API and then to the model. The developer supplies documents with citing switched on. The Claude API then breaks their contents into chunks, the minimum citable pieces. Finally Claude writes a response whose claims carry pointers back to those documents. This provide, process and respond sequence is how the citations feature works on all active Claude models.